**Q: My MCP server paginates `tools/list`. Do all pages need identical cache settings?**

Only the scope must match. Under the Model Context Protocol proposal SEP-2549 (created 2026-04-09, status Final), each page of a paginated result, one that includes `nextCursor`, is independently cacheable. Every page carries its own `ttlMs` (time-to-live in milliseconds), and its clock starts when that page was received. Servers MAY vary it, such as a longer TTL for early pages of a stable list and a shorter one for the final page.

`cacheScope`, which controls who may cache the response, is stricter: servers MUST apply the same value to all pages of a given list request. If the first page is `"private"`, all later pages are too. Check the current MCP specification for later changes.